Monthly for material accounts and quarterly for immaterial ones is a schedule that keeps every balance sheet account under reconciliation. An immaterial account is checked less often, but it is still included, because the rule covers all balance sheet accounts on a defined frequency. Anthropic's finance plugin, found in the knowledge-work-plugins repository on GitHub, calls this practice "Completeness" in the best practices of its reconciliation skill.